# Automatic raises in the effective spend limit report

In a Claude Enterprise organization, a member's spend limit can be raised temporarily when a spend-limit increase request is approved automatically. List Effective Spend Limits (`GET /v1/organizations/spend_limits/effective`, a beta Claude API endpoint that Claude Console organizations cannot use) shows this in each row's `auto_raise` field.

Whether the field has content depends on the origin of the limit. It is `null` unless the row's `source` is the member's own per-user limit and that limit has an automatic raise. A row with a per-user limit carries the user-scope shape in both `scope` and `source`:

```json
{"type": "user", "user_id": "user_01WxYzAbCdEfGhJkMnPqRsTu"}
```

When a raise exists, the object has three members, shown here with placeholder values:

```json
{
  "expires_at": "2019-12-27T18:11:19.117Z",
  "reverts_to": {"amount": "50000", "type": "amount"},
  "spend_limit_increase_request_id": "spend_limit_increase_request_id"
}
```

`expires_at` is an RFC 3339 datetime that marks the start of the limit's next period. The raised amount stays in force until Anthropic reverts it some time later, which means the timestamp can already be in the past. `spend_limit_increase_request_id` is the tagged ID, beginning `slir_`, of the request whose automatic approval set the limit.

`reverts_to` says what the revert will do, and it has two variants. The one shown above, with type `amount`, applies when the member had a per-user limit before the raise; the revert restores that earlier figure, which is given as a string. The other variant has type `inherited`. It applies when the member had no per-user limit for the period beforehand, and the revert then removes the limit so that any inherited one takes effect again.